**Q: Can I keep passing `ENG` as the space when I move my Confluence scripts from v1 to v2?**

Not as the space ID. The v1 API of Confluence Cloud used string space keys such as `ENG`, but v2 needs the space's numeric ID. The confluence-api skill's reference in Anthropic's claude-tag-plugins repository notes that space IDs, page IDs and comment IDs in v2 are all numeric strings, meaning digits carried as text.

The key is still useful for finding the ID. Look the space up with this query parameter:

```
?keys=ENG
```

Then use the numeric ID you get back wherever v2 asks for a space, for example in `GET /api/v2/spaces/{spaceId}/pages`.